# Troubleshooting: deletions and setting changes missing from the Compliance API Activity Feed

**A chat is gone, but the feed shows no `claude_chat_deleted`.**
Check whether your organization's retention policy removed it. Deletions made by that policy leave no `claude_chat_deleted`, `claude_project_deleted` or `claude_published_artifact_deleted` activity for chats, projects or published artifacts. The absence of a `*_deleted` entry is therefore no evidence that content survives. What the feed does capture is an admin editing the policy: that appears in `claude_organization_settings_updated` as a `data_retention_periods` update.

**A cloud session's deletion has not appeared.**
The `ccr_session_deleted` activity, which records a deleted session in the cloud, may trail by hours or days when the Compliance API or the retention policy deleted the session's chat. It is stamped with the deletion time in `created_at`, not the arrival time. Re-read earlier time windows and drop duplicates by `id`. If the session went away because a user deleted a scheduled task, the activity will never be recorded.

**A setting behaves differently, yet nobody's change is logged.**
Activities like `claude_organization_settings_updated` exist only when someone saves a change. Anthropic altering a setting's default produces no entry. Call the Get effective organization settings endpoint to see the value now in force.

**The name of a deleted file cannot be resolved.**
Names and titles come from the Compliance API metadata endpoints, not the feed. You pass the activity's `claude_file_*`, `claude_proj_doc_*` or `claude_artifact_version_*` ID to the matching endpoint with a Compliance Access Key holding the `read:compliance_user_data` scope. That lookup stops working once the file, project document or artifact is deleted, and it is unavailable for activities carrying no such ID.